Suppose a Claude Code session was started in `packages/api/`, and the change also involves the sibling package `packages/shared/` or code in a separate repository. Claude can both read and edit those other locations within one session. The two ways to give it that reach are the `additionalDirectories` setting and the `--add-dir` flag.